# Design note: copies and updates in Claude Science sharing

Some things you share from Claude Science in Claude are copies, and one kind passes your updates along. Knowing which is which tells you when to share again.

**A link to a single result is a copy of one version.** You create the link on a computer by opening a figure, table, or protein structure in your chat, selecting **Share** above it, and choosing the audience. The chat itself isn't shared. To refresh what the link shows, open the newer version of the result and select **Share** again; the button may read **Shared**. For a notebook file, the copy includes the code, so check for keys and passwords beforehand. Some results, such as SVG figures, have no **Share** button.

**A continued chat is a separate copy.** On Team and Enterprise plans without HIPAA compliance enabled, a teammate can continue a chat you shared. Their new chat keeps the shared messages and files, your attachments among them. Nothing in your original chat changes.

**A shared skill delivers updates.** A skill is a saved pipeline that lab members run on their own data, and sharing one needs a Team or Enterprise plan. Teammates who turn it on can ask Claude to run it, and they receive your updates. A teammate who wants to run the skill on their own compute must also have a copy of its scripts on that machine.